A consultant supports several client companies that run the Claude for M365 Office add-ins through third-party platforms. Users quote differently worded login errors, and he wants to know whether they describe different problems.

They are all the 401 error, meaning an invalid or expired auth token. The chat pane's wording depends on the connection:

| Connection | Message |
| - | - |
| LLM gateway | "Your organization's gateway didn't allow this request (HTTP 401)." |
| Microsoft Foundry | "Your organization's Foundry setup didn't allow this request (HTTP 401)." |
| Vertex AI with `gcp_base_url` | "Your organization's Vertex gateway didn't allow this request (HTTP 401)." |
| Other connections | "Authentication failed. Please sign out and sign back in." |

Even with that last message, he checks the token and configuration first, since logging out deletes saved Outlook conversations.